Claude Enterprise gives admins three further ways to manage spend limits and usage, according to Anthropic's August 2026 guide to cost visibility and control. They can automate the review of spend limit increase requests. They can identify members who are close to their spend limit. They can also find members whose usage is changing rapidly.